**Decision guide: when does `/demand-draft` stop, continue or warn?**

The `demand-draft` skill in the litigation-legal plugin of Anthropic's claude-for-legal repository drafts demand letters from a completed intake. Several conditions change what it tells Claude to do. Paths below sit under `~/.claude/plugins/config/claude-for-legal/litigation-legal/`.

**Is `demand-letters/[slug]/intake.md` missing?** The skill refuses to proceed, because that file is required. It also loads `CLAUDE.md` for house style and demand-letter practice (seed-doc paths, insurance-tender timing, the materiality threshold for matter creation).

**Is there another matter with the same counterparty?** The skill checks `matters/_log.yaml` for existing related matters and offers a cross-link.

**Was the pre-draft checklist already run elsewhere?** The `--skip-gate` flag bypasses it. The flag is available but logged, and it is for use only when the checklist was run separately and documented.

**Does the draft need a particular version number?** Passing `--version=N` produces `draft-vN.docx`. The next version number is the default.

**Would a sentence expose internal legal analysis?** The checklist's privilege waiver scan separates the substance of that analysis from the bare conclusion. If any sentence would reveal the substance, it has to be rephrased before drafting begins.

**Do the facts reach beyond the intake's jurisdiction?** The draft assumes the jurisdiction the intake identifies, along with the forum's rule on settlement communications: FRE 408 in federal, the state equivalent otherwise. A different forum, a different counterparty's home state or a choice-of-law question means the draft may not apply as written, so it should be confirmed before sending. The skill's reason is that legal rules, deadlines, fee-shifting and statutory hooks vary materially between jurisdictions.